The compilation timeout for Claude structured outputs is 180 seconds, and the Claude API enforces it as a final limit on schema complexity. Schemas can pass the explicit check, which covers the number of tools with `strict: true`, and still reach the timeout if they compile into something very large. The remedy is to make the schema less complex.